**Q: I've written TypeScript for years and have my own habits. What does the Anthropic TypeScript SDK expect for private members, casts and silencing the compiler?**

The style notes in the CLAUDE.md of `anthropic-sdk-typescript` are specific. Private members use `#name`, not the TypeScript `private` keyword. Functions return `unknown` where you might have returned `any`. Unions are narrowed with their discriminator, not with a structural cast, and `as never` and `as unknown as` casts are avoided unless absolutely necessary.

For cases where the type checker is the one that is wrong, the notes call for `@ts-expect-error` with a reason instead of `@ts-ignore`. The reason given for that choice is that the suppression then fails when it's no longer needed.